Suppose an evaluation script asks OpenAI for several candidate answers in one call and then ranks them. After the script's OpenAI SDK client is pointed at the Claude API (`https://api.anthropic.com/v1/`), there is nothing to rank within a response, because Claude's OpenAI SDK compatibility layer returns exactly one item in `choices[]` every time. Raising `n` does not help, since the layer answers with a 400 error whenever `n` is anything but 1.